Kenji maintains a small static website and wants Claude's next job, renaming and tidying a few hundred template files, to execute on his own machine. He tried starting the request from the desktop app instead of the browser, expecting that to keep it local, and the task still went to the cloud.

The device makes no difference here. His message box has no separate Chat and Cowork options, so the two are combined, and Cowork tasks begun in a conversation run in the cloud on every device. On Pro, Max, and Ultra plans, no setting changes that.

For new tasks that run only on his computer, Kenji should use Claude Code in the Claude Desktop app. If he has already made progress in Cowork, he can carry it over: select **Download task data** in the task, unzip it, open the folder in Claude Code, and run `/port-task-data`.